# Anatomy of an Action Template: Forward Bug Reports to Engineering

The email-agent demo in the anthropics/claude-agent-sdk-demos repository describes actions, which are specific operations that a user triggers with one click in the chat interface. Each action starts from a template, a TypeScript file that the chat agent instantiates with precise parameters during a conversation. One example template in the demo's Actions Specification (v2) is "Forward Bug Reports to Engineering", stored at `agent/custom_scripts/actions/forward-bugs-to-engineering.ts`. It passes a customer's bug report to the engineering team along with a priority assessment and reproduction steps.

The file imports three types from the demo's shared type definitions and exports two things: `config`, which holds metadata and the parameter schema, and `handler`, the async function that does the work.

```typescript
import type { ActionTemplate, ActionContext, ActionResult } from "../types";

export const config: ActionTemplate = {
  id: "forward_bugs_to_engineering",
  name: "Forward Bug Reports to Engineering",
  description: "Forward customer bug reports to the engineering team with priority assessment and reproduction steps",
  icon: "🐛",
  parameterSchema: {
    type: "object",
    properties: {
      emailId: { type: "string", description: "Bug report email to forward" },
      priority: {
        type: "string",
        description: "Bug priority level",
        enum: ["P0 - Critical", "P1 - High", "P2 - Medium", "P3 - Low"]
      },
      affectedFeature: { type: "string", description: "Which feature/component is affected" },
      reproducible: { type: "boolean", description: "Whether the bug is reproducible" }
    },
    required: ["emailId", "priority", "affectedFeature"]
  }
};

export async function handler(
  params: Record<string, any>,
  context: ActionContext
): Promise<ActionResult> {
  // fetch, analyze, forward, label, notify
}
```

The `parameterSchema` is a JSON schema for an object with four properties. Three strings are mandatory: `emailId` picks the email, `priority` rates the bug and `affectedFeature` names the feature or component. The boolean `reproducible` is absent from `required`, so it can be omitted. Priority is not free text, since its `enum` admits only four labels, running from "P0 - Critical" through "P1 - High" and "P2 - Medium" to "P3 - Low".